`vault_ids` is a create-only session parameter in Claude Managed Agents (beta). It holds vault IDs, which are references to MCP credentials. The SDK exposes the parameter on the session update method too, but the API rejects it there with the message "Not yet supported". Vaults therefore have to be attached in the request that creates the session, since `sessions.update()` cannot add them afterwards.